Dev raised Claude's reasoning for one difficult afternoon of debugging, and the next morning Claude Code was still at the higher setting.

How long an effort level lasts depends on how you confirm it. For `low`, `medium`, `high` or `xhigh` in an interactive Claude Code session on your machine:

* Pressing `Enter` in the `/effort` slider or the `/model` picker, or typing a level after `/effort`, saves the level as your default.
* Pressing `s` in the slider or picker applies it to this session only. This requires Claude Code v2.1.257 or later.

Dev had typed `/effort xhigh`, which saved it. Next time he can open the slider and press `s`. Saved levels are stored per model under the `modelSettings` key in user settings, so each model keeps its own level.